**Matching on `agent_id` in the TypeScript Agent SDK**

`agent_id` (Agent SDK v0.3.292 or later) is the field to use when linking a subagent's assistant messages to its task events, since it equals the `task_id` on those events. Avoid pairing a message's `parent_tool_use_id` with a task event's `tool_use_id`. That pairing breaks once a tool call resumes the subagent: the task events carry the resuming call's `tool_use_id`, while the messages keep the `parent_tool_use_id` of the call that first started the subagent.

```typescript
// tasks is your own Map of task events, keyed by task_id
if (message.type === "assistant" && message.agent_id) {
  const task = tasks.get(message.agent_id);
}
```